Phrases such as "we propose" and "we estimate", or presenting a passage as a plan, let a report mark an idea as its own. They matter where the report sets out its own sequencing or timing, which a reader must never be led to take for standard practice. Which signal to use is left to judgement. The guidance is part of the "Facts versus ideas" rule in the style guide of Anthropic's Clinical Trial Forecast skill (anthropics/life-sciences repository).